**Q: When Claude asks me to approve an edited image in QuickDesign, is a description of the picture enough, or should I get the file?**

You should get the file. The confirmation rules of the QuickDesign skill, in the anthropics/claude-plugins-community repository, make this a hard requirement for a banana edit (a Nano Banana image edit that will feed a Seedance video). The approval message must give the rendered image's file path and/or public URL, both when available, and never only a verbal description:

```
Path : /Users/enes/Downloads/funtle-seg1-edit.png
URL  : https://tempfile.aiquickdraw.com/vnp/220afa84...jpeg
```

The URL line is dropped if the image isn't uploaded yet, and the path line is dropped if it exists only remotely. The reason is that you open the file natively in Finder, Preview or a browser. You don't see the inline render that the agent saw through the Read tool.